Showing the iOS Simulator in Claude Desktop's Code requires macOS 15 or later and Xcode, and in third-party (3P) deployments it stays hidden until a setting is switched on. One caution applies: Code's sandbox does not contain the tools that Claude uses for the simulator. The setting, which v19.9903.0 introduced on 2026-12-10 with a default of off, is `iosSimulatorEnabled`.